**Decision guide: what to do next after an OAuth sign-in attempt over an MCP tunnel (Claude Enterprise)**

You have tried to connect a Model Context Protocol (MCP) server's connector in claude.ai. Claude reaches the server through an MCP tunnel, whose hostnames accept connections only from Claude, and the server uses OAuth. Your next step depends on what claude.ai shows after you signed in at the identity provider and approved access.

**The connector shows as connected.** This is the expected outcome, and it means OAuth sign-in through the tunnel works. If sign-in was the only thing in question, you are finished.

**It shows as connected, and members will use the server's tools.** Run one more check: test the tunnel with a tool call. That test covers the MCP server's tools, in addition to the sign-in that you already confirmed.

**It doesn't show as connected.** Describe the symptom that you saw, then match it against the sign-in troubleshooting entries in the MCP tunnels documentation for Claude Enterprise.

**It doesn't show as connected, and you just published split metadata.** Split metadata means that you edited the authorization server's metadata and the MCP server's `/.well-known/oauth-protected-resource` so that they send Claude to tunnel hostnames. Confirm that Claude has read the edited documents:

* If the connector has **Tunnel OAuth configuration** on (the connector setting that holds the endpoint URLs), an Owner has to remove the connector and add it again with the setting off. Members then have to connect again.
* For any other existing connector, wait 5 minutes so that Claude reads the metadata again at the next sign-in.

Repeat the attempt afterward. If the connector still isn't connected, go to the sign-in troubleshooting entries with the symptom. If it is connected, move on to the tool call.